**I set `sandbox.credentials.preset` to `"standard"`, so the Code tab in Claude Desktop hides my SSH and cloud credentials too, doesn't it?**

Not necessarily. In some sessions in Claude Desktop's **Code** tab, sandboxed shell commands can read the credential locations that Claude Code's Bash sandbox hides by default, such as `~/.aws` and `~/.ssh`, even with `sandbox.credentials.preset` set to `"standard"`. Which Desktop sessions hide these locations can change, so current behavior isn't something to rely on. Configure each location you need hidden or readable explicitly, even if your sandboxed commands already work: in `~/.claude/settings.json`, use a `deny` entry in `sandbox.credentials.files` to hide a path, or `sandbox.filesystem.allowRead` to make one readable. If your organization restricts `allowRead` to managed settings, your administrator adds that entry.